A factory's control-room software is written in native C++ with plain Windows windows, and its maintainer, Ingrid, must add a live video panel so technicians can be seen from the floor. Smooth playback matters most to her, and she wonders whether a .NET interface would be worth the switch.

The video-sdk/windows skill in the partner-built Zoom plugin describes three ways to integrate the Zoom Video SDK for Windows: Win32, WinForms and WPF. For Win32 apps it describes using the SDK directly with the Canvas API, where the SDK renders to an HWND, the handle of a window in the app. The skill says this option gives the best performance of the three. WinForms and WPF instead go through a C++/CLI wrapper with raw frames and image conversion. Ingrid keeps her Win32 design and follows the Win32 option in `examples/dotnet-winforms/README.md`.